A chief operating officer has five minutes before a leadership meeting and no time to read a long table of account movements. She asks the finance team whether the monthly draft from Claude includes anything shorter.

It does. The variance-commentary skill, part of the month-end-closer plugin in Anthropic's anthropics/financial-services repository, specifies two pieces of output. The first is the commentary table, which shows each flagged line with its current, prior and budget values, its changes against prior and budget, and a one-sentence driver explaining the movement. The second is a short narrative of 3–5 sentences summarizing the period's biggest movers.

She can read the narrative to learn which lines moved most, then turn to the table for any line that needs detail. The repository's README notes that such outputs are drafts staged for human sign-off.